Base44 is available through the Claude Marketplace. An organization that has an existing Anthropic commitment can apply that commitment to the app-building platform, and the listing states that "Everything runs on your existing Anthropic credits." The listing also invites prospective buyers to contact the team to find the right path for their organization.